**A health panel that only knows green and red**

An operations developer shows each MCP server in her TypeScript Agent SDK app as either "up" or "down". Users complain that a server marked down was only waiting for them to sign in.

The SDK's `McpServerStatus` type has five states rather than two, and her panel can show each one:

```typescript
type McpServerStatus = {
  name: string;
  status: "connected" | "failed" | "needs-auth" | "pending" | "disabled";
  serverInfo?: { name: string; version: string };
  error?: string;
  config?: McpServerStatusConfig;
  scope?: string;
  source?: string;
  tools?: {
    name: string;
    description?: string;
    annotations?: { readOnly?: boolean; destructive?: boolean; openWorld?: boolean };
    _meta?: Record<string, unknown>;
  }[];
};
```

Only `name` and `status` are always present. `serverInfo`, `error`, `config`, `scope`, `source` and `tools` are optional, so she checks each before rendering it. Every `tools` entry has a `name` and may add a `description`, `annotations` (`readOnly`, `destructive`, `openWorld`) and `_meta`. `source` requires Agent SDK v0.3.274 or later, and `_meta` requires v0.3.280 or later.